# Decision Guide: Branch Points in a privacy-legal DPA Review

Anthropic's privacy-legal plugin includes dpa-review, a skill for reviewing Data Processing Agreements (DPAs). Its workflow runs in five steps: load the playbook, get the DPA and fix the direction, review term by term against the right playbook row, check consistency with the privacy policy, and output a redlined review memo saved per house style. Along the way, the skill tells Claude how to handle these conditions.

**Does the playbook still contain placeholders?** If `~/.claude/plugins/config/claude-for-legal/privacy-legal/CLAUDE.md` has not been filled in, stop and prompt the user to do setup.

**Is a customer sending its DPA?** The organization is then the processor, so read the "When we are the processor" table.

**Is the DPA going to a vendor, or is it the vendor's own?** The organization is the controller, so read the "When we are the controller" table.

**Is the direction unclear?** Ask the user. The direction comes before anything else in the review, because a mistake there inverts every recommendation.

**Are matter workspaces enabled with a matter active?** Load that matter's `matter.md` for its context and overrides, and write the results to `~/.claude/plugins/config/claude-for-legal/privacy-legal/matters/<matter-slug>/`.

**Would another matter's files be relevant?** Leave them unread unless `Cross-matter context` is `on`.

**Did the search of the outputs folder turn up nothing?** When the counterparty or activity is new, record that in the review itself, for example "No prior triage or PIA on this counterparty in outputs folder", where PIA means privacy impact assessment. The reviewing attorney can then see that the check was carried out.